Responsibility for product descriptions and product content rests with the provider, and Anthropic gives no warranty that such content is accurate, complete, or error-free. This notice appears on the Claude Marketplace page for Serval, the Claude-powered service management platform. The same notice says that a customer who purchases, deploys, accesses, or uses Serval agrees to follow the provider's terms of service, plus the terms of any applicable open source licenses bundled with it.